# Naming the program in a Claude Desktop `sshHostCommands` entry

Claude Desktop can run Claude Code on a remote machine over SSH. The `sshHostCommands` settings key lets users create that machine from Desktop with their organization's command-line tool. An entry's `command` field holds the program and arguments that create the machine and print its host. Desktop runs the command on the user's computer, saves an SSH connection to the printed host, and connects.

**macOS and Linux.** The program can be written in two ways: as an absolute path, or as a bare name found on the `PATH` that the user's login shell exports.

**Windows.** A bare name isn't an option. The program must be an `.exe`, `.cmd`, or `.bat` file, given by an absolute path that begins at the drive letter. Because the entry is JSON, each backslash is doubled, or forward slashes are used instead. With a placeholder tool, both of these are valid values:

```json
"command": "C:\\Tools\\acme-dev.exe create"
```

```json
"command": "C:/Tools/acme-dev.exe create"
```

**Shell syntax.** Pipes, variables, and quoted arguments belong in a script file. On macOS and Linux, the script is executable, starts with a shebang (`#!`) line, and `command` is set to its absolute path. On Windows, the syntax goes in a `.cmd` or `.bat` file, which Desktop runs through `cmd.exe`.

**The running environment.** Desktop launches the program with no terminal and no input, so nobody can answer a prompt. A tool that requires a login has to be signed in from a terminal beforehand. The program also has a deadline: Desktop stops it after 10 minutes.

Desktop never stops or deletes the machines themselves. Each one keeps running, and can keep costing money, until someone deletes it with the tool.